The operations director of a travel agency owns her company's Claude Team organization. Her staff want Claude's code to pull data from one supplier's website, and she would like to permit that site without opening the whole internet.

Team and Enterprise owners have full control over code execution and file creation. In Organization settings > Capabilities, she can enable or disable the feature for the whole organization, control network access and configure domain whitelisting, which restricts access to specific approved domains.

Her Team plan defaults to package managers only. She switches to allowing network egress to package managers and specific domains, then adds the supplier's domain individually. All domains would grant full internet access except for Anthropic's legal blocklist and is the riskiest option. MCP (Model Context Protocol) connections and artifacts can send data whatever this setting is, so she should evaluate them separately.